**Getting a fresh access token when refreshing isn't an option**

Some active Linked billing connections can't be refreshed at all. For these, the customer repeats the approval with an unchanged `scope`, you receive a new access token, and no unlink is involved. If the reason for replacement is exposure, such as a token written to a shared log, unlink first, because the old token isn't revoked by another approval. These are the connections whose customer didn't approve the `offline_access` scope, the only source of a refresh token. The flow is part of Claude Platform OAuth (beta).